**Textbook passage: when may an agent loop act on a tool call from Claude Opus 5.6?**

An agent loop receives `tool_use` blocks from Claude, executes them and returns results. Claude Opus 5.6 changes what the loop must verify first and how it reads certain calls.

The first test concerns the whole response. With structured outputs or strict tool use, where JSON or tool inputs follow a schema, the loop inspects the stop reason before the content. Tool calls run only at `tool_use`, and a JSON output is usable only at `end_turn`. This matters because Claude Opus 5.6 can stop with `schema_enforcement_failed`, a value unknown to code from Claude Opus 5.5, 5, 4.8, 4.7, 4.6, 4.5 or 4.1 and from Claude Sonnet 5.5 or 5. Such code should adopt the latest SDK version.

The second test applies when those features stream. A call that never receives its `content_block_stop` event is unfinished, so it is neither run nor sent back, and the stream can end with an `error` event. Silence alone doesn't signal failure: output comes in larger pieces, up to 30 seconds apart, so short idle timeouts must be lengthened. These responses can also use more output tokens than they return, which is why `max_tokens` (`maxTokens` in Java and PHP, `MaxTokens` in C# and Go) should be about twice the expected output, thinking included.

Computer use, in which Claude operates a screen, adds its own rules for loops written against earlier tool versions. The request declares `computer_toolset_20260801` and drops the old version's beta header. Several actions can arrive in one turn, so the loop processes every `tool_use` block. Each block's `name` identifies the action, replacing `input.action`, and each result repeats the `toolset_name` of the block that it answers.